**Strange one: my Claude Code mod's `$.audio.play` chime works while I'm looking at the Desktop app, but not when I've switched to my browser. Shouldn't it play in the background?**

Not unless it loops. In a cloud session in the Desktop app's Code tab, a clip that a Claude Code mod starts with `$.audio.play` is skipped when the window doesn't have focus at that moment. The same skip happens when a permission prompt or a question is waiting for your response. Clips that loop are the exception to both cases. To hear a non-looping clip, click in the window or respond to the waiting prompt or question, then trigger the clip again.